Every minute, a Python script at a video-captioning startup should record how busy the company's self-hosted agents are. The developer has the environment's ID and needs to know the call and what comes back.

In Claude Managed Agents (beta), the Python SDK reads a self-hosted environment's queue statistics like this:

```python
import os

import anthropic

client = anthropic.Anthropic()

stats = client.beta.environments.work.stats(os.environ["ANTHROPIC_ENVIRONMENT_ID"])
print(f"depth={stats.depth} pending={stats.pending}")
```

The result has type `work_queue_stats` and four fields, which the script reads as attributes:

```json
{
  "type": "work_queue_stats",
  "depth": 0,
  "pending": 0,
  "oldest_queued_at": null,
  "workers_polling": 0
}
```

`depth` counts items waiting to be claimed, `pending` counts items claimed but unacknowledged, `oldest_queued_at` timestamps the oldest item still queued, and `workers_polling` counts workers that polled in the last 30 seconds. The script belongs outside the worker host and uses the organization API key.